# How to run an EDR sensor inside the Claude Desktop virtual machine (Claude for Government, beta)

Claude Desktop on Claude for Government runs the shell commands and model-written code from Cowork, and from file analysis in Chat, inside a dedicated local virtual machine. Endpoint security software installed on the device doesn't see processes inside that virtual machine, although the traffic it produces leaves from the device's own IP address. An agency can place an endpoint detection and response (EDR) sensor inside the virtual machine instead. This capability is in beta.

1. **Check the platform and version.** The devices need Claude Desktop 6.6395.1 or later, on macOS or Windows.
2. **Check the vendor.** The sensor has to come from an approved vendor.
3. **Review the data flow before deploying.** The sensor can send prompts, files, and Claude's responses to your EDR vendor. The **Allowed network hosts** setting doesn't limit the sensor's traffic.
4. **Open the right policy.** On macOS, edit the computer-level profile. On Windows, edit the machine-wide policy. Find the `bootstrapUrl` entry.
5. **Add two keys beside `bootstrapUrl`:**

| Key | Value |
| --- | --- |
| `coworkEDRIntegration` | The path of the vendor's package on the device |
| `coworkEDRIntegrationVendor` | The vendor's ID |

Keep in mind which work the sensor's location covers. The virtual machine is always the execution path for the code and shell commands that Claude runs in Chat and Cowork on Claude for Government. Sessions in Code, the software development mode of Claude Desktop, run on the workstation itself rather than in that virtual machine.